Retiming the subtitles for a three-hour documentary keeps Claude busy for a long while, and a captioning studio's app sometimes receives a response before the job is done. The developer sends it back to continue, and the scene files that were already corrected have disappeared.

The early response has the `pause_turn` stop reason, meaning the API paused a long-running turn of the code execution tool. Resuming takes two things. First, pass the response back as-is in the next request so Claude can continue its turn. Second, put the paused response's container ID in that request's top-level `container` parameter; with the Python SDK, that is `container=response.container.id`.

The studio did the first step and skipped the second. A follow-up without the ID runs in a new container, so every file written earlier in the turn is lost.